Farah, a backend developer working in Python, wants her own function to inspect file changes before her agent makes them. She knows what the check should do, but she isn't sure which arguments the function takes or where to plug it in.

In the Python Claude Agent SDK (`claude_agent_sdk`), that function is a hook callback: an `async def` that takes `input_data`, `tool_use_id` and `context`. She wraps it in a `HookMatcher`, lists it under an event name in `ClaudeAgentOptions`, and passes the options to `ClaudeSDKClient`:

```python
from claude_agent_sdk import ClaudeSDKClient, ClaudeAgentOptions, HookMatcher

async def protect_env_files(input_data, tool_use_id, context):
    # her check goes here
    return {}

async def main():
    options = ClaudeAgentOptions(
        hooks={"PreToolUse": [HookMatcher(matcher="Write|Edit", hooks=[protect_env_files])]}
    )
    async with ClaudeSDKClient(options=options) as client:
        await client.query("Update the README")
```

`PreToolUse` runs before a tool call, and `"Write|Edit"` restricts the hook to those two tools, so Bash commands don't trigger it.